Options for Bash sandboxing in Claude Code are gathered in one settings object. Three of its members are objects themselves: `filesystem`, `network`, and `credentials`. The remaining members are `enabled`, `failIfUnavailable`, `excludedCommands`, `autoAllowBashIfSandboxed`, `allowUnsandboxedCommands`, `allowAppleEvents`, `allowNestedUserNamespaces`, `enableWeakerNestedSandbox`, `enableWeakerNetworkIsolation`, `bwrapPath`, `socatPath`, `ripgrep`, and `ignoreViolations`. The parent key that contains every one of them is `sandbox`, so `enabled`, for instance, is written inside it and referred to as `sandbox.enabled`.